Estimating the savings from prompt caching starts with knowing which Claude model will serve the request, because no single read rate holds everywhere. A read costing 5% of base input price applies to Claude Sonnet 5.5, Claude Sonnet 5.6, Claude Opus 5.5 and Claude Opus 5.6. The lower rate of 2.5% applies to Claude Fable 5.1, Claude Fable 5.2, Claude Mythos 5.1 and Claude Mythos 5.2. Models outside those two groups pay 10% of base input price for a cache read.